**Matching a customization need to a Claude Code feature**

A developer who wants to change how Claude Code works in a project can end up with needless complexity, or build the wrong thing entirely, by reaching for a feature meant for another job. The need decides the choice. Standards that always apply belong in CLAUDE.md, expertise needed only sometimes belongs in skills, isolated delegated work goes to subagents, event-triggered operations are hooks, and external tools come through MCP servers. These are the five customization options in Claude Code.